**Q: I'm new to this. How does Claude decide which code is even worth looking at when it tries to shrink an app's attack surface with the Claude Security plugin?**

In the Default Attack Surface Reduction stage of Anthropic's Claude Security plugin for Claude Code, Claude builds two inventories while establishing its baseline. The first lists the entry points: network listeners and their pre-auth message handlers (the ones that run before authentication), entry files, exposed endpoints and any bundled tools. The second records what a default install actually uses, which Claude works out by reading, since nothing of the target is built or run in this stage. The gap between "reachable by default" and "used by default" is the candidate set, the code that the stage goes on to examine.